Forwarding a hash from an end user's form straight into a Claude API call is risky in Ruby if the hash lands among the extra parameters. Should one of its keys match the name of a documented parameter, the user's value overrides the one that the application set. The Anthropic Ruby SDK applies this override to three options under `request_options:`, and for security reasons they take trusted input data only: `extra_query`, `extra_body` and `extra_headers`.